# Assumptions behind missing-data analyses

Each way of handling missing trial data carries an assumption about the values that were never observed. The clinical-trial-protocol skill, published in Anthropic's anthropics/life-sciences repository, notes these assumptions in its guidance for the missing-data part of a protocol's statistical plan.

Two of the skill's primary methods share the MAR (missing at random) assumption. The Mixed Model for Repeated Measures, abbreviated MMRM, is described as fitting continuous endpoints collected at several timepoints, and it draws on all data with no imputation step. Multiple imputation takes the other route: MICE or a similar procedure produces 20-50 imputations, and Rubin's rules combine them. A third method, LOCF (last observation carried forward), presumes that a participant's outcome stays unchanged after dropout. The skill generally advises against LOCF, with an exception for fields where it is the standard.

Five sensitivity analyses accompany the primary method. A complete case analysis uses observed outcomes only and depends on the MCAR (missing completely at random) assumption. The worst-case analysis gives the intervention arm the worst outcome and the control arm the best, which the skill labels conservative. The best-case analysis reverses this, with intervention best and control worst, and is labeled optimistic. A tipping point analysis identifies the assumptions that would change the study's conclusions. Pattern-mixture analysis models outcomes according to the pattern of missingness, and the skill lists it for cases where the missingness is potentially informative.